**New here. I started a bunch of Claude Managed Agents sessions while experimenting and didn't save their IDs. How do I get a compact overview of them?**

List them from a terminal with the `ant` CLI:

```sh
ant beta:sessions list --transform '{id,title,status,created_at}' --format jsonl
```

The `--transform` expression selects four fields from each session: its unique `id`, its human-readable `title`, its `status` (`idle`, `running`, `rescheduling` or `terminated`) and its `created_at` timestamp in ISO 8601 form. The `--format jsonl` option sets the output format to JSONL.

Keep in mind that the session list operation is paginated. Once you spot the session you want, pass its `id` to `ant beta:sessions retrieve --session-id` to fetch that single resource.